**Hand-rolled HTTP client vs. Claude Code: why does only mine die on this 400?** Both run in a `limited` cloud sandbox (Claude Managed Agents, beta). My Messages API request fails with a message containing:

```
cannot be redeemed from a sandbox with restricted network access; retry without it
```

**Answer:** The thing that can't be redeemed is the fallback credit attached to the request. Following that 400, the request can be sent again with the credit left off. Claude Code and the Claude Agent SDK make that second attempt automatically, which is why your Claude Code runs carry on. A client you wrote yourself has to resend without the credit on its own. The other fix is to move the call out of the sandbox. Editing `allowed_hosts` won't help, because the error comes from the Claude API.